`{domain}.{action}` is the naming convention for event type strings in Claude Managed Agents (beta). The part before the dot gives the domain, and the part after it gives the action. In `user.message` the domain is `user` and the action is `message`; `agent.message` pairs the same action with the `agent` domain; `session.error` combines `session` with `error`.